**`extracted_variables` in the synthetic test data notebook**

`extracted_variables` is a Python dictionary in the Claude Cookbook notebook "Generate synthetic test data for your prompt template". It maps each template variable name, such as `DOCUMENTS` or `QUESTION`, to the value Claude generated for it. The notebook fills it by looping over `variables`, the set of names found in the template, and searching `result`, Claude's output, for a tag pair with that name. The search starts at the `<variables>` tag, and each match is stripped of whitespace before it is saved.

```python
extracted_variables = {}
for var in variables:
    var_match = re.search(f"<{var}>(.*?)</{var}>", result[result.index("<variables>") :], re.DOTALL)
    if var_match:
        extracted_variables[var] = var_match.group(1).strip()
```